Priya, a data analyst at a regional insurer, restarts her notebook several times a day, and each restart turns the same training tickets into vectors again. The Python `VectorDB` class in the Claude Cookbook guide "Classification with Claude" (published May 19, 2024) avoids that repeated work. Its `load_data(data)` method makes two checks before it asks VoyageAI for embeddings, the numeric vectors used to find similar tickets:

```python
def load_data(self, data):
    if self.embeddings and self.metadata:
        print("Vector database is already loaded. Skipping data loading.")
        return
    if os.path.exists(self.db_path):
        print("Loading vector database from disk.")
        self.load_db()
        return
```

When embeddings and metadata are already in memory, the method returns at once. When `./data/vector_db.pkl` (the value of `self.db_path`) exists, it loads that file. Only if both checks fail does it embed the training texts and save the database. After her first run, Priya's restarts read from disk.